The tres-cost-basis skill for the TRES Finance plugin in Claude Code adds a follow-up check when some assets lack a cost basis. If any of those assets is non-trivial, meaning not spam or virtual, Claude is told to run the financial issues query filtered to HIGH severity and look for `missing_fiat` issues, which mark sub-transactions with no fiat price. On finding them, the skill has Claude look up historical prices automatically at each transaction timestamp, present them, and offer to apply them through a bulk fiat edit.